Over a weekend, an open-source contributor named Farid wants to add support for another system to DataHub. He needs a design before coding, a check of his code afterward, and some assurance that the project's rules for such code have actually been read.

Three slash commands in the DataHub Skills plugin, listed in the Claude marketplace, address connector development:

```
/connector-planning
/connector-review
/load-standards
```

`/connector-planning` plans a new DataHub connector: it researches the source system (the system being connected), maps entities, designs the architecture and creates a planning document. `/connector-review` reviews DataHub connector code for standards compliance and quality. `/load-standards` reads all the golden connector standard files and confirms that they have been loaded. Farid can use the first for his design, the second for his finished code, and the third for the assurance he wanted.